About 2,470 words of core concepts, roughly 13,500 words of detailed specifications and around 6,000 words of complete working command examples make up three layers of guidance on Claude Code slash commands. The smallest is SKILL.md, which also contains common patterns and an overview of plugin features. The two larger layers, references and examples, are loaded by Claude when the task calls for them. This arrangement is called progressive disclosure, and it is how the command-development skill in the plugin-dev toolkit is organized.